**Who can use MCP App entry points in Claude**

Entry points, which let people open an MCP App from Claude's Artifacts page without asking for it, have three limits. The organization must have access to entry points. The connector must be either a Verified directory connector or a custom connector; one installed from a Community listing can't have entry points. The user needs the unified Claude experience, which combines chat and Cowork. When any of these isn't met, people open the app by asking Claude for it in a conversation.